A flower wholesaler's Valentine's rush is over, and so is the Slack channel where buyers worked with Claude. The developer has been searching the Python client for a method that clears Claude's stored data for that one channel.

It sits in the beta Claude Tag API, open only to Claude Enterprise organizations, under `client.beta.organization.claude_tag.slack_channels`. With the Enterprise Admin API key in `ANTHROPIC_API_KEY`, pass the channel's `slch_` ID to `delete`:

```python
client = anthropic.Anthropic()

deleted = client.beta.organization.claude_tag.slack_channels.delete(
    "slch_011CZkZmRt4vNq8sHbYw2KdX"
)

print(deleted.slack_channel_id)
```

The call removes the channel from Claude Tag, and the last line prints the removed ID. There is no undo. To protect channels in use, the API usually refuses the request while Claude is on in the channel, so the developer first sets the channel's `enabled` setting to `false`.